# Questions and answers: getting a Zoom auth listener to compile on Windows

These answers follow the Virtual Method Implementation Guide for the Windows Meeting SDK, part of the partner-built Zoom plugin in `anthropics/knowledge-work-plugins`.

**What comes before the class in the header template?**
`AuthServiceEventListener.h` begins with these lines, in this order, and then defines `class AuthServiceEventListener : public IAuthServiceEvent`.

```cpp
#pragma once
#include <windows.h>
#include <cstdint>
#include <auth_service_interface.h>
#include <iostream>

using namespace ZOOM_SDK_NAMESPACE;
```

**How many methods does `IAuthServiceEvent` require?**
It requires 6, and the template declares each with `override`: `onAuthenticationReturn`, `onLoginReturnWithReason`, `onLogout`, `onZoomIdentityExpired`, `onZoomAuthIdentityExpired` and `onNotificationServiceStatus`.

**Is any of them handled differently?**
Only the last one is. `onNotificationServiceStatus` sits between `#if defined(WIN32)` and `#endif`, once around its declaration in the .h file and again around its definition in the .cpp file.

**What happens when one is left out?**
The compiler raises error C2259, "cannot instantiate abstract class". The message means that one or more pure virtual methods, those ending in `= 0` in the SDK header, have no implementation in the listener. The notes attached to the error list the members concerned.

**What is the procedure for clearing that error?**
The guide gives four steps. Start with the compiler error to learn which methods are missing, then look up their signatures in the SDK header file. Next, add each method to both the .h and .cpp files. Finally, use the `override` keyword.

**Why does `override` matter?**
The keyword catches signature mismatches. Parameter names may differ from the SDK's, but parameter types and order must match exactly.